**Q: Do I have to run `git add` and write a message before using `/commit` from the Commit Commands Plugin?**

No. In Anthropic's Commit Commands Plugin for Claude Code, `/commit` generates the commit message and stages the relevant files itself. After editing code, you run:

```bash
/commit
```

The command works through six steps. It analyzes the current git status, then reviews both staged and unstaged changes. Next it examines recent commit messages so that the new one matches the repository's style, and it drafts an appropriate message. Finally it stages the relevant files and creates the commit. Since unstaged changes are part of the review, work that you have not yet added to the staging area is taken into account when the message is written.